The Sent connector listing in the Claude marketplace offers two example prompts under "Try asking". The first names a message template, `order_shipped`, and asks Claude to send it to a phone number on WhatsApp and then check if it was delivered. The second is a setup question about an SMS number type: "What do I need to set up a 10DLC sender in the US?"